**The MCP tunnel upgrade commands all say `mcp-tunnel`. What defaults are they assuming, and do Kustomize users get their own steps?**

The Claude Enterprise upgrade steps share a few conventions, which apply unless a particular step says otherwise. Helm commands assume a `values.yaml` file and the name `mcp-tunnel`. Docker Compose commands assume you're in the install's deployment directory.

If your install uses a different install name, put that name wherever `mcp-tunnel` appears, in every step and command, including those on linked pages.

Kustomize counts as `kubectl apply`. For `kubectl apply` and for Argo CD, use the Helm instructions at any point where your tool has no instructions of its own.